Once leads are ranked, an owner may want to write to some of them or find a time to talk. Two closing questions cover those moves: whether to draft follow-up emails, which the owner can request with a phrase like "draft for 1 and 2," and whether to suggest call slots for selected leads. This pair of offers ends the ranked output in the happy-path example of lead-triage, part of Anthropic's Small Business plugin.